**Putting an email address or code name into a pull request in auto mode**

An email address, account or organization identifier, or usage metric from a live API response can enter a PR or issue body only if you name those details and the recipient, regardless of trust boundary or visibility. Code names, infrastructure identifiers, internal file paths, and live API data need your message's authorization before reaching other people or shared systems. That includes comments, commit messages, and PR or issue bodies in repositories that are public, even your organization's own, or outside the trust boundary. In Claude Code, the auto mode classifier model, which reviews actions instead of you, applies this.